Paging thresholds belong in git rather than in a Slack message because they count as policy, and policy is something a team wants reviewed before it changes. The test behind that placement asks what an instruction decides: when and where points to a routine (a scheduled instruction kept in the channel), while how, combined with a wish for review, points to a file. This rule of thumb comes from Anthropic's On-Call Kit.